"Cowork for Nonprofits" is an on-demand Anthropic webinar about Claude Cowork. In Anthropic's description of the webinar, "Cowork is Claude you can hand off work to, not just chat with." The description goes on to say how the handoff starts: the user describes what is needed and points Cowork at the source material.